The trade-study-report skill, part of the Claude for Manufacturing plugin in Anthropic's claude-plugins-official repository, separates hard requirements from scored criteria. A hard requirement is one that a design option must meet. When an option breaks one, the skill classes it as "disqualified, not low-scoring." Its reference file `decision-memo.md` gives three kinds of violation as examples: exceeding the envelope, missing a mandatory certification, and failing a pass/fail load case. An option in any of these situations is excluded outright instead of receiving a reduced score.